The `cease-desist` skill in the `ip-legal` plugin of `anthropics/claude-for-legal` describes a cease-and-desist letter as one that asserts a legal right and demands that someone stop doing something. It calls sending one a first step toward litigation: the recipient can file a declaratory judgment action in a forum of its choosing, and overbroad or bad-faith assertions can be used against the sender. On the other side, the skill says, receiving such a letter "starts a clock and forces a decision."